Every request from a farmers' market vendor assistant pays to store its prompt, yet none ever reuses it. The prompt is a fixed vendor handbook followed by a timestamp, and the developer put the reuse marker on the timestamp.

That placement explains the symptom. In prompt caching on the Claude Messages API, a `cache_control` breakpoint is safe anywhere, but on a block that differs per request, such as a timestamp or a user's arbitrary input, it writes a new entry every time and never gets a hit. Reads require the breakpoint at the end of a stable prefix, ahead of any varying block. In Python:

```python
system=[
    {"type": "text", "text": handbook,
     "cache_control": {"type": "ephemeral"}},
    {"type": "text", "text": f"Current time: {now}"},
]
```

The handbook stays identical across requests, so later calls can read its cache entry while the timestamp after it keeps changing.